**Our staging workspace gets a few Claude requests a day. Will key webhooks there be as fast as in production?**

Expect them to be slower. For organization webhooks (beta on the Claude API), the usual timings assume that each workspace using the customer-managed encryption key gets about one Messages API request a minute. At that rate:

- `external_key.failed` usually arrives within 30 minutes of someone disabling the key or removing Anthropic's access to it. Requests might still be succeeding when it lands.
- `external_key.recovered` usually arrives about 30 minutes after the key works again.

With less traffic, both events take longer. Anthropic sees a refusal only when a request uses the key, so if no request uses it at all, `external_key.failed` might never come.